**Quick one: if reads outside the working folders are blocked, can Claude still open a file I attach in an SSH session?**

Yes, unless the remote machine runs Windows. When `blockReadsOutsideWorkingDirectories` is set for a Claude Desktop SSH remote session, in which Claude Code runs on the remote host, files that a user attaches stay readable. A Windows host is the exception: there, the key puts both the attachments and the session's plugin files outside the reach of Claude's file tools. So if Claude's file tools can't read an attachment, look at the operating system of the host you connected to and whether your policy sets this key.